**Q: Should I bake each job's input files into the image? We spin up a separate container for every session of self-hosted Claude Managed Agents.**

A: Use a mount for this. When you start a container for each session, stage that session's files in a directory and mount the directory as the container's working directory, the place where the agent keeps its files. The agent then finds its inputs there. For outputs, wait until the container exits and collect the resulting files then. Don't look for an endpoint to do either step, since no API serves the working directory in self-hosted Claude Managed Agents. How files move depends on what runs your sandboxes, and this stage, mount and collect pattern is the one for a container per session.